**What does Claude Code do when the organization default model conflicts with our own restrictions?**

It checks the Claude Enterprise organization default (v2.1.196 or later) against your restrictions before adopting it. If `enforceAvailableModels` is set and `availableModels` uses the default prefix matching, an organization default that isn't on the allowlist is remapped to a listed model, provided the member can use one. If the default is disabled through organization model restrictions, or unavailable for the member's account, Claude Code skips it. The Default option can then take another role default or the organization-wide default; failing that, it resolves as though no organization default existed. Defaults blocked by `deniedModels` or an `"exact"` `availableModelsMatch` list follow those settings' own rules.